**Q: I left a bash approval open over a coffee break, clicked Allow, and got a red error about a crash. Should I file a bug?**

The setup guide for the assistant-ui × Claude Managed Agents quickstart (anthropics/claude-quickstarts) calls this expected. The approval gate waits indefinitely, but the sandbox that runs the commands does not stay hot forever. After a `bash` approval sits for several minutes, the first execution after Allow can return:

```
Tool execution was interrupted by a crash. Please retry.
```

As the guide describes it, the tool result carries the error, the agent re-issues the command behind a second, fresh gate, and the warm sandbox runs it. The UI shows the failed attempt in red above the retry. The guide advises leaving that visible and pointing demo audiences at it as the recovery path working.